**Patterns in the advanced-workflows reference**

The `advanced-workflows.md` reference, part of the command-development skill in Anthropic's plugin-dev plugin, groups Claude Code slash command designs under headings. "Multi-Step Command Patterns" holds three: the sequential workflow command, the state-carrying workflow, and conditional workflow branching. A separate heading, "Command Composition Patterns", includes command chaining and the pipeline pattern among its entries. Each of these five patterns comes with an example command written in Markdown with YAML frontmatter.